An architecture firm buys Claude API access from a reseller. The reseller's gateway looks up the customer label afresh on every turn, and when the lookup cache misses, it sends the turn unlabeled.

The label is the ID of a `passthrough` user profile, the type for a company that buys API access from you. It must stay the same through a conversation. A switch between that ID and another ID, or none, in either direction, lets the API drop earlier thinking blocks, as it does blocks from another account. The reply is then produced without that reasoning.

The gateway should read the ID from its customer record and send it on every turn:

```python
message = client.messages.create(
    model="claude-opus-5-6",
    max_tokens=1024,
    messages=[{"role": "user", "content": "Hello, Claude"}],
    user_profile_id=profile_id,
)
```

The Python SDK turns `user_profile_id` into the `anthropic-user-profile-id` header.